**Q: A colleague told me skills served from an MCP server are a Claude Code thing only. Our users mostly chat with Claude on their phones and in the browser, so are they out of luck?**

Your colleague is mistaken. Skills served from MCP connectors also load in Claude chats on the web and in the desktop and mobile apps, on Pro, Max, Ultra, Team, and Enterprise plans.

A few conditions apply. For members who sign in on a Team or Enterprise plan, the organization must turn skills on before Claude can load them. Anthropic keeps skills off for some connectors. Claude can also ask the user before it loads a skill. Certain chats don't load skills on any plan, including chats without a supported model and most chats with **Auto** selected in the model picker.